# Troubleshooting: a Claude Code network secret can't be saved or isn't sent

A network secret is an API key or token stored on a Claude Code cloud environment. Anthropic's agent proxy adds it to requests for the secret's listed hosts after they leave the session's VM.

**First, test it.** Start a cloud session in the environment and ask Claude to call the API, for example with `curl`. A working secret makes the API answer as if the key were in the request. Don't look for the key in the session's environment variables, because it doesn't appear there.

**The list shows Not sent.** Open the environment for editing at claude.ai/code and select the **Network secrets** row in the **Edit cloud environment** dialog. The note under a secret marked **Not sent** says why and what to do. Check for overlap too: when two secrets share a host, the agent proxy sends only one of them.

**The host is wrong.** To change a secret's hosts, delete the secret and add it again with **Add secret**, then **Add**. Have the key ready, since a saved value can't be viewed again. **Add** saves the secret without the dialog's **Save changes** button.

**The API can't be reached.** Requests leave from Anthropic's network, so the API has to accept connections from the internet.

**No secret can be saved.** Network secrets are available on Pro, Max, Ultra, Team, and Enterprise plans, and only in Anthropic-hosted environments. A self-hosted environment doesn't have them, and an organization that uses customer-managed encryption keys can't save them.